**Q: I spend half my day jumping between viewers for proteins, alignments and papers, and then fiddling with plot code. What can I actually look at and change inside Claude Science?**

Claude Science displays proteins, alignments, genomic tracks, chemical structures and PDFs in their native form, and no extra installation is required. For figures, you can add an annotation to ask a question or request an edit. The agent then reads the code that produced the figure and edits it directly. Writing happens in the same place: you can write up results alongside the analysis that produced them, with rendered Markdown and LaTeX previews.